**Which part of Teaching AI Fluency deals with students making responsible choices about AI work?**

That is the Delegation-Diligence loop. In Claude Academy's Teaching AI Fluency course, it is the loop that students leverage for responsible design and decision making, and instructors learn to help them use it. It is one of two loops in the course, and it sets strategic direction. Take care not to confuse it with the other one, the Description-Discernment loop, which concerns the moment-to-moment craft of conversing and building shared context with AI. The strategic decisions made through Delegation-Diligence form the container in which those tactical interactions take place.